**Inherited an Inference hooks setup: what am I looking at?**

*The previous admin left. There's a health area with several fields, and everything reads zero. Good sign?*

The area on the Claude Enterprise Inference hooks settings page describes your AI security server, which returns allow or deny verdicts:

- **Endpoint status:** Healthy, Tripped, Not enforcing, or Not configured until an endpoint is saved.
- **Failures per minute:** averaged over the last 2 minutes.
- **Block rate:** the share of verdicts that are denials, visible while the rollout percentage is below 100.
- **Circuit breaker tripped:** the time of the last trip, if any.
- **Recent errors:** the latest failures.

Zeros are weak evidence. The panel is best-effort, and when Anthropic can't read the counters it displays zero failures and no errors, so it can't prove health by itself.